**If I send my skill to two teammates in Claude Enterprise, can they change it? And does an admin have to enable that first?**

They can't change it. Under the Skill sharing setting, you share a skill directly with specific colleagues, and those colleagues can use it without being able to edit it. The same goes for a plugin you made (a bundle of skills with other components such as connectors and sub-agents).

You may not need an admin at all, because Skill sharing is on by default. The exception is an organization that has set a skills preference, where that default doesn't apply. Your role matters as well: the sharing capabilities of a custom role decide who can share.